Everything a tile manufacturer's pattern-naming agent needs is in the files it is given, so its developer wants web browsing switched off while the rest of the toolset stays available.

In the Anthropic Terraform provider (beta), that is set inside the `anthropic_beta_agent` resource for Claude Managed Agents. The `agent_toolset_20260401` entry of `tools` holds a `default_config` and a `configs` list, and each `configs` entry is keyed by tool name:

```hcl
resource "anthropic_beta_agent" "patterns" {
  name  = "Pattern Namer"
  model = { id = "claude-opus-5-6" }
  tools = [{
    agent_toolset_20260401 = {
      default_config = { permission_policy = { auto = {} } }
      configs = [
        { web_fetch = { enabled = false } },
        { web_search = { enabled = false } },
      ]
    }
  }]
}
```

The model is written as an object with an `id`, not as a bare string. With the `auto` policy shown, a call can pause until the client approves or denies it.